**What `allowed_callers` enforces and what it doesn't**

Two things follow from the `allowed_callers` field in Claude API programmatic tool calling: it controls how a tool is presented to Claude, and it is validated against `tool_choice`. It is not a hard API-level block on direct calls. Supported models such as `claude-opus-5-6` are strongly guided to respect it, but a tool set to `["code_execution_20260120"]` can still appear in a direct `tool_use` block like the one below. Clients should be ready to handle that for any tool they define and must not treat the field as a security boundary.

```json
{
  "type": "tool_use",
  "id": "toolu_abc123",
  "name": "query_database",
  "input": { "sql": "<sql>" },
  "caller": { "type": "direct" }
}
```